**A one-off question from a phone**

Between site visits, Elena, a landscaper, uses her phone to help a neighbor draft a cover letter. She doesn't want Claude to mix the neighbor's career into what it knows about her own.

On the latest version of Claude Mobile, she can turn memory off for that single chat, so Claude neither uses nor adds to its memory there:

1. Start a new chat.
2. Tap "+" next to the message box.
3. Turn off the "Memory" switch and close the sheet. If the switch isn't visible, tap "More" first.
4. Send the first message.

If Elena later wonders whether she flipped the switch, she can open the "+" menu again. The switch stays visible there (under "More" in some versions) but is locked after the first message, so she can check the chat's setting at any time but can't change it.